Three Amazon-related platforms offer Claude Opus 5.5, and each names the model with a different string. On Claude Platform on AWS there is no prefix, so the model ID is `claude-opus-5-5`, the same value used on every other platform outside Bedrock. On Amazon Bedrock the ID gains one prefix and becomes `anthropic.claude-opus-5-5`. On Amazon Bedrock (bedrock-runtime) it gains a longer prefix and becomes `global.anthropic.claude-opus-5-5`. A developer choosing among them matches the model ID to the exact platform option.